**Q: What ways of structuring a skill's instructions does Anthropic's skill-creator skill in the financial-services repo describe?**

It describes two workflow patterns. They appear in `references/workflows.md`, a reference file of the skill-creator skill inside the financial-analysis plugin of Anthropic's anthropics/financial-services GitHub repository. The full path is `plugins/vertical-plugins/financial-analysis/skills/skill-creator/references/workflows.md`.

The first pattern is the sequential workflow, meant for complex tasks, where operations are broken into clear steps that follow one another. The second is the conditional workflow, meant for tasks with branching logic, where the skill guides Claude through decision points. Each pattern comes with a short Markdown example: filling a PDF form for the sequential pattern, and choosing between creating and editing content for the conditional one.